**What's the currency-watch file in the claude-for-legal AI Governance plugin for?**

It is a watch list of the parts of AI law most likely to have changed. The file, `references/currency-watch.md`, is titled "AI Governance Currency Watch" and belongs to the AI Governance plugin (ai-governance-legal) in Anthropic's GitHub repository anthropics/claude-for-legal. It was last verified on 2026-05-10. Its premise is stated plainly: "AI law moves faster than model training data." For that reason it says to verify any effective date, threshold or obligation against a current source before relying on it. The entries cover enacted US state AI laws, implementation of the EU AI Act, and US federal developments.